An alert that treats every Compliance API `rate_limit_error` as overspending by your organization will sometimes be wrong. One 429 of that type means only that too many large session transcripts are being read at the same time, with no limit exceeded on your side. Its message wording may change, so string matching is unreliable. The stable marker is the error code `transcript_read_server_busy`, found in `error.details.error_code`.